List Connectors (`GET /v1/organizations/connectors`), in the beta Claude Connectors API for Claude Enterprise organizations, takes optional filters as query parameters. `created_at[gt]`, `created_at[gte]`, `created_at[lt]` and `created_at[lte]` are RFC 3339 timestamp bounds that can be combined. `directory_connector_ids[]` accepts at most 100 directory listing IDs, each prefixed `mcpd_`. `enabled` is a boolean matched against the connector's on/off switch, and `installation_source` is `directory` or `custom`.

```bash
curl 'https://api.anthropic.com/v1/organizations/connectors?installation_source=custom' \
    -H 'anthropic-version: 2026-10-21' \
    -H 'anthropic-beta: ce-connectors-2026-09-16' \
    -H "Authorization: Bearer $ANTHROPIC_API_KEY"
```